A company that runs both Claude Enterprise and Claude Platform organizations is represented across all of them by a single parent organization. To administer that parent level directly, admins use a console at admin.claude.com that belongs to the parent organization itself. Anthropic introduced this console as part of centralized management, which it announced in beta on November 5, 2026.